**When the Claude Security plugin for Claude Code deals with CWE IDs, which list of weaknesses does it line them up against?**

It uses CWE-1003. CWE stands for Common Weakness Enumeration, a catalog of weaknesses published by The MITRE Corporation, and CWE-1003 is a view of that catalog titled "Weaknesses for Simplified Mapping of Published Vulnerabilities". The Claude Security plugin, in the GitHub repository anthropics/claude-plugins-official, maps CWE identifiers to entries of this view. It also carries the titles of those entries. The plugin itself runs a team of agents as security researchers on a codebase inside a Claude Code session, and its `NOTICE.md` file of third-party notices describes the CWE-1003 mapping.